# The order of onboarding in Claude Managed Agents

Getting a first agent running on Claude Managed Agents, Anthropic's hosted agent product, follows a fixed sequence of four beats. The `/claude-api managed-agents-onboard` interview and the Console quickstart share it.

**Describe** comes first: the developer says what the agent is for. **Agent** is second, and it yields a proposed configuration for the developer to react to. **Environment** is third and settles the sandbox. The agent's tools execute either in a sandboxed container that Anthropic provisions for each session or, under a `self_hosted` environment, on the developer's own worker. **Session** is last. A session is one run of the agent, and this one is a live test.

Authentication appears late in that sequence by design. The principle is named "value before credentials", and it governs the Console quickstart and the command alike: no request for authentication is made until the developer has gone from an idea to a session that is ready to run.

Session setup is also the point where a credential first has a job to do. It binds when `sessions.create()` is called, and the smoke test then exercises it. Take an agent that posts build summaries to Slack. The need for a Slack credential is mentioned during the agent beat, when the Slack MCP server is suggested, so the later request is expected. The developer supplies the credential in the fourth beat, where it is bound to the session and tried out.

| Beat | Question it settles | Credential collected? |
|---|---|---|
| Describe | What is the job? | No |
| Agent | How is the agent configured? | No, only flagged |
| Environment | Where do tools execute? | No |
| Session | Does it run? | Yes, once |